To keep things tidy, Ingrid plans to point a user profile's US and EU traffic for Claude on Google Cloud's Agent Platform at one shared bucket.

The Claude API's beta endpoint Update Google-Managed Data Controls rules that out, because a bucket can serve only one region. She needs a separate bucket for each. They go in `buckets`, an optional map of region codes inside a `storage` (customer-owned storage) object of type `enabled`. Here is a body for `POST /v1/user_profiles/{user_profile_id}/providers/google/data_controls`, with made-up values:

```json
{
  "storage": {
    "type": "enabled",
    "buckets": {
      "us": {"project_number": "123456789012", "bucket_name": "team-us"},
      "eu": {"project_number": "123456789012", "bucket_name": "team-eu"}
    }
  }
}
```

An object with those two fields assigns the region's bucket. Sending `null` for a region removes its bucket, and an unlisted region keeps the one it has. While the control is on, one region or more must have a bucket.